**`claude-lock.json` sets the limit of what `ant apply` controls**

`claude-lock.json` is the lockfile in which `ant apply` (`ant` CLI 1.30.0 or later) records the ID of each Claude API resource it created from a file. Its entries are the complete set of managed resources. An agent built in the Claude Console or created with `ant beta:agents create` has no entry, and `ant apply` cannot adopt it. A file describing that agent is treated as a new resource, so applying it creates a second agent and leaves the original unchanged. The exception is a Console **Export as code** download, which ships with its own lockfile.